**Tool set of the Retool plugin for Claude**

The Retool plugin for Claude lists 23 tools on its Claude marketplace page. Every tool name begins with the prefix `retool_`, as in `retool_list_apps` or `retool_get_organization`. Going by their names, the tools cover eight kinds of object: resources, apps, workflows, users, user invites, folders, environments and the organization.